# Design note: why the MCP Inspector does not detect the protocol era by default

**Background.** The 2026-07-28 revision of the Model Context Protocol (MCP) made substantial changes, which split servers into two eras: legacy, before the revision, and modern, as of it. The MCP Inspector models era as a first-class setting on each server and keeps it separate from the transport. A single HTTP URL may therefore be examined under either era, and several tabs change their UI and traffic to match.

**The tempting default.** One of the three settings, `auto`, looks convenient. It sends a `server/discover` probe first and drops back to `initialize` whenever the outcome is anything other than modern.

**The decision.** The Inspector defaults to `legacy`, which sends a plain `initialize` and never probes. The governing rule is that a debugging tool must not auto-probe.

**Reasons.**

- *Stalls.* A `server/discover` probe stalls against silent legacy stdio servers.
- *Transcript pollution.* Developers open the Inspector to read the recorded exchange between client and server, and a probe that they never asked for contaminates that record.

**Consequence.** Moving a server to `auto`, or to `modern` (which pins `2026-07-28`), is an explicit act by the user. The traffic in the **Protocol** tab then corresponds to a client that behaves the way the user configured it, and it shows what the server would have seen from that client. A developer who points the Inspector at a server and changes nothing sees a legacy `initialize` handshake, and must select `auto` or `modern` to exercise the 2026-07-28 protocol.